**Q: Which HCLSoftware tools get Claude first?**

Three products were named as the first when Anthropic announced its partnership with HCLTech on October 21, 2026. They were HCL BigFix, for endpoint management; HCL AppScan, for application security testing; and the Actian AI analyst, for data and analytics. These were the starting point of a wider plan in which HCLSoftware, which became an Anthropic independent software vendor (ISV) partner, would embed Claude in select products across cybersecurity, automation, business process applications, and application development.